An advertiser who wants to know partway through a month how spend will finish against an agreed budget can start from a month-to-date export of daily spend. Exports from Google Ads, Microsoft, Meta or LinkedIn all serve. Projecting the month-end figure from them and proposing budget moves is the stated job of ad-budget-pacing, a skill in the Claude marketplace plugin Google Ads and Meta Ads Skills by PaidSync.ai.